**Q: Claude Code's telemetry rows describe my environment. If one of my variables holds a token or my hostname, does the value end up in there?**

It does not. When the `telemetry` mod built into Claude Code looks at the environment to fill in a row, a variable whose value is a secret, or names a person or a host, is read for whether it is set and nothing more. The value itself is not taken. The shell gets narrow treatment as well: it is recorded as its basename, from a closed list, rather than as a full path. Both limits belong to the mod's wider rule that nothing free-form reaches a row.